**`tool.offer` and the main conversation's tool list**

A `tool.offer` hook is where a Claude Code mod changes the main conversation's tool list. The mod calls `$.ui.invalidate('tool.offer')`, and the hook returns `isOffered` together with `breakPromptCache: true`. After that, the prompt cache starts over. Sending a changed tool list this way requires Claude Code v2.1.331 or later.

```js
$.ui.invalidate('tool.offer')
// the tool.offer hook returns:
return { isOffered, breakPromptCache: true }
```